A recipe-sharing site is about to let cooks register with their Claude account. The current draft creates the profile silently, saves the name and email address, and keeps them indefinitely.

Sign in with Claude (beta) comes with obligations under Section 2 of Anthropic's [Linked Identity Terms](https://www.anthropic.com/legal/linked-identity-terms). They concern Sign-In Data, such as the user's name and email address.

The site must maintain a privacy policy that covers this data. It has to show the cook that policy, along with the site's own terms, before it creates an account, so the silent registration needs a screen in front of it.

Indefinite storage also has to change. The site must delete Sign-In Data within 30 days after the cook's account with the site closes, or at the cook's request. The exception is data that the law requires it to keep.